**Return values of a Claude Code `settings.read` hook**

A `settings.read` hook is the handler through which a Claude Code mod takes part in settings reads, and it has three possible returns. Giving back the result of `next(e)` unchanged leaves the settings as they are; `next(e)` calls the next handler in the chain. Returning `{ value }` changes the settings. Returning `{ deny: reason }` refuses the request.

```javascript
on('settings.read', async ($, e, next) => {
  const read = await next(e)
  return read // leaves the settings as they are
})
```